In the Claude Code VS Code extension, a session reaches the browser at one of two moments: as it starts, or when you type `@browser`. On Claude Code v2.1.287 or later, the choice comes from the same key that turns Chrome integration on for interactive CLI sessions, `claudeInChromeDefaultEnabled` in `~/.claude.json`. A value of `true` gives the connection at session start. Both `false` and an unset key leave it waiting for `@browser`.